**Avoiding a silent reset to defaults after an upgrade**

A developer behind a museum's exhibit-guide agent had a helper script fail on her first upgrade attempt. She reran it and copied `.env` across, and she assumes that the new release now has everything.

One more file needs to move. In a Docker Compose upgrade of self-hosted Claude Managed Agents, `keep-names.sh` records database and volume names in `.env`, while `compose.config.yaml` is the settings file. If the script failed or didn't run the first time, she also copies the settings file from the old Compose directory, using the new directory's full path:

```bash
cp compose.config.yaml "<new-directory>/"
```

The omission is easy to miss, because a server without her settings file starts with default settings and gives no warning. The copy overwrites the new file, so she redoes any edits that she made there for the new release.